The xTiles plugin for Claude has two workflow tools and three user tools among the 24 on its Claude marketplace listing.

Workflow tools:

```
xtiles_list_workflows
xtiles_get_workflow
```

User tools:

```
xtiles_get_current_user
xtiles_get_user_timezone
xtiles_search_users
```

All five names use the verbs `list`, `get` or `search`. The plugin's list of tools contains no other name that mentions a workflow or a user.